**Q: I keep seeing "code intelligence plugins" mentioned for Claude Code. What do they actually do for me?**

A code intelligence plugin equips Claude with two things your editor already has: live diagnostics and go-to-definition. With diagnostics, Claude notices a type error or missing import caused by its own edit before you run your build. With symbol navigation, it locates definitions and references by symbol instead of by text search.

Each plugin covers one language and depends on a language server binary that you install on your machine. The plugins work in terminal sessions of Claude Code. In cloud sessions, plugin language servers aren't started, so neither benefit is available there.